# Code review: a script that runs Claude Code's ultrareview with `claude -p`

**Submitted change**

```bash
# Review the PR in the cloud and leave the findings as a comment
claude -p '/code-review ultra 1234 --post'
```

**Background.** Ultrareview is Claude Code's research preview cloud code review. Outside an interactive session there are two entry points, a `claude -p` run and the `claude ultrareview` subcommand, and they behave differently.

**Comment 1: this line never posts.** A `claude -p '/code-review ultra'` run exits before the findings arrive, so no comment reaches the pull request. Switch to the `claude ultrareview` subcommand with `--post`, which works for `github.com` pull requests on Claude Code v2.1.227 or later. Running the subcommand with that flag is your consent, so Claude Code posts without a prompt.

**Comment 2: keep the flag on every invocation.** `--no-post` is the default, and Claude Code decides nothing from earlier runs. Each run that should publish findings must ask for it.

**Comment 3: watch two edge cases if the script is reused for branch reviews.**

- *No merge base.* When the branch shares no history with the base, or the repository has no base branch, ultrareview reviews every tracked file instead. That fallback needs a full clone and obeys the usual size limits. It launches when you run `claude ultrareview` yourself or confirm in the launch dialog. Under `claude -p` it refuses, states that the review would cover every file, and directs you to an interactive session.
- *First commit.* On v2.1.277 or later, a repository's first commit is reviewed in full, within the same size limits, only after confirmation in the launch dialog. Both `claude -p` and the subcommand refuse it, so neither can handle this case. Untracked files also cause a refusal, with advice to `git add` the ones you want reviewed.